The access token from `ant auth login`, the sign-in command, has an expiry, and the Anthropic Ruby SDK does nothing to extend it. The sign-in stores the token and the SDK reads it for Claude API requests, but the SDK doesn't renew it. Once the stored token has expired, those requests fail with an authentication error.